A new paralegal at a property company tries to draft a letter to a tenant, Claude refuses to proceed, and she wants to know what it was looking for. The `demand-draft` skill in the litigation-legal plugin of Anthropic's claude-for-legal repository loads three files under `~/.claude/plugins/config/claude-for-legal/litigation-legal/`:

```
demand-letters/[slug]/intake.md
CLAUDE.md
matters/_log.yaml
```

The first is the completed intake for the demand named by `[slug]`. It is required, and the skill refuses to proceed if it is missing. `CLAUDE.md` supplies demand-letter practice, including seed-doc paths, insurance-tender timing and the materiality threshold for matter creation, plus house style. Tone, compliance period, marking and signer do not come from that file, because they are settled per matter. `matters/_log.yaml` is checked for existing related matters with the same counterparty, so that Claude can offer a cross-link.